At a film post-production house, each finished project ends with a teardown routine, and each new one begins with storage setup. The developer expected setup to need stronger credentials but was surprised that retiring some workspaces did too.

In a Claude Console organization, the Admin API classes requests that change where data is stored or how it is protected as sensitive actions. These include creating, changing and activating External Storage, plus archiving a workspace that has External Storage attached:

```
POST /v1/organizations/external_storage
POST /v1/organizations/external_storage/{external_storage_id}
POST /v1/organizations/external_storage/{external_storage_id}/activate
POST /v1/organizations/workspaces/{workspace_id}/archive
```

The condition on the last line matters: the archive request is on the list when the workspace has External Storage attached. By default, all of these are sent with an access token that has the `org:admin` scope, not an API key. Both routines should therefore run with that short-lived token.